**The "Fully open" posture for Claude**

"Fully open" is a governance posture in which Claude users can create personal skills and share skills and their own plugins with peers and with the whole organization. Oversight continues: admins monitor skill adoption and usage and curate plugins, and champions (departmental adopters who lead Claude use) run quarterly skill reviews. The skill and plugin policy settings in Organization settings are:

- Skills: On
- User-created skills: On
- Skill sharing: On
- Publishing: Open